**Three workloads that gain less from an executor and advisor pair**

An app that answers one question per exchange leaves a planning model with no plan to make. A product that simply passes requests to whichever model the user picked has already handed the cost and quality decision to that user. A job where each turn truly needs the stronger model's whole capability has few mechanical turns to delegate. All three are weaker matches for the Claude API's advisor tool (beta), in which a faster executor model gets mid-generation guidance from a more intelligent advisor model.